Managed Agents has prompt caching always on, so a developer does nothing to enable it. Cache entries there use a 5-minute lifetime by default, and both cache reads and cache writes appear in the session's usage. The Messages API behaves differently: caching is opt-in, and a request enables it with `cache_control`, either at the top level or on content blocks.